**What `--agent` changes in a Claude Code session's prompt**

With `--agent`, a whole Claude Code session runs as a subagent. For a custom subagent, its system prompt replaces the default Claude Code system prompt entirely, the same way `--system-prompt` does, unless the agent's prompt is empty. `CLAUDE.md` files and project memory still load through the normal message flow, even when the agent's definition sets `omitClaudeMd`. If you run the session with `-p` as a custom agent that has its own prompt, it also starts without the git status snapshot.